A knitting-pattern marketplace launched its Claude assistant in mid-2025, and a developer is building a lifetime cost chart that starts on launch day.

The newer endpoints can't reach that far. On Claude Platform's beta Usage and Cost Analytics API (`/v1/organizations/analytics/usage` and `/v1/organizations/analytics/cost`), `starting_at` is required and has two limits: it must fall on or after 2026-01-01, and within the last 456 days.

For anything earlier, the legacy Admin API reports have no date floor. `GET /v1/organizations/usage_report/messages` supplies tokens and `GET /v1/organizations/cost_report` supplies costs. Both are still supported but absent from the SDKs, so they're called with raw HTTP.

Availability varies by platform. A Console organization has both reports, Claude Models on Google Cloud (Anthropic managed) has only the usage report, and Claude Platform on AWS has neither.